A throwaway scripted Claude Code session often has no use for a saved transcript or a saved list of prompts. Claude Code can leave both unwritten, whether the session is interactive, launched with the `-p` flag, or run through the Agent SDK. The switch is the environment variable `CLAUDE_CODE_SKIP_PROMPT_HISTORY`, and the value that keeps prompt history and session transcripts off the disk is `1`. In Windows CMD:

```batch
set CLAUDE_CODE_SKIP_PROMPT_HISTORY=1
claude
```